**Timeline of Requests in the Zoom User-and-Meeting Chain**

The function `provisionUserWithMeeting`, from the Zoom plugin's "User and Meeting Creation Chain" use case in Anthropic's knowledge-work-plugins repository, sends its requests to Zoom in a fixed order. It chains the zoom-rest-api skill twice, once for users and once for meetings.

**First: the token.** The `getAccessToken` helper uses Server-to-Server OAuth. It joins the environment variables `ZOOM_CLIENT_ID` and `ZOOM_CLIENT_SECRET` with a colon, encodes them in base64 and sends them in an `Authorization: Basic` header. The request is a POST with a null body to `https://zoom.us/oauth/token?grant_type=account_credentials&account_id=<ZOOM_ACCOUNT_ID>`, and the token comes back as `access_token`.

**Second: the user.** A Licensed account, type 2, is created with the action `autoCreate`, which makes the user active right away.

**Third, only if needed: the wait.** When the new user's status is not `active`, the function polls. Each poll reads the user's details, `status` among them:

```javascript
const response = await axios.get(
  `https://api.zoom.us/v2/users/${userId}`,
  {
    headers: { 'Authorization': `Bearer ${accessToken}` }
  }
);
```

Polling is one of two waiting methods shown in Step 2 of the use case. It carries the label "Simple", while the alternative, a webhook, carries the label "Production recommended".

**Last: the meeting.** A `POST https://api.zoom.us/v2/users/{userId}/meetings` request schedules it, again with a Bearer token. The endpoint path takes a user ID or an email, and the JSON body holds `topic`, `type`, `start_time`, `duration`, `timezone`, `agenda` and `settings`.